Converting leads in Salesforce, updating or upserting records in bulk (upserting updates a record when it exists and adds it when it does not), and creating, updating and deleting records are all tasks that can be done from Claude. The route runs through Windsor.ai, and the plugin that offers these Salesforce operations appears in the Claude marketplace under the name Windsor.ai for CRM.